After a long conversation, Priyanka advised a client to change course on part of a portfolio. She now wants a single write-up that shows what the client's situation was, what she advised, and why. The evidence is scattered between records of their interactions and the client's latest figures.

The Wealthbox plugin for Claude, which provides advisor workflows for Wealthbox CRM, has a skill for this called `document-recommendation-suitability`. It takes two kinds of input, interaction evidence and current financial data, and combines them into a complete record. That record has five parts: the client context, the recommendation, the targeted risk, the supporting rationale and the resulting work. For Priyanka, the advice, the reasoning behind it and the work that follows from it all end up in the same record.